**First-day checklist: a TypeScript developer joining a Bedrock project**

This list takes a new workstation to the point where it can call Claude on Amazon Bedrock's `bedrock-runtime` endpoint, which offers the `InvokeModel` and `Converse` APIs. Requests through Bedrock aren't quite identical to requests sent straight to the Claude API, so the setup starts on the AWS side.

1. **Account.** Confirm that an AWS account exists and that programmatic access is configured for it.
2. **CLI.** Install the AWS CLI. Version `2.13.23` is the oldest acceptable one.
3. **Credentials.** Enter them with the AWS configure command. Alternatively, open **Command line or programmatic access** in the AWS dashboard and follow the directions in the window that appears.
4. **Check.** Confirm that the credentials work:

   ```bash
   aws sts get-caller-identity
   ```

5. **SDK.** Add Anthropic's TypeScript package for Bedrock:

   ```bash
   npm install @anthropic-ai/bedrock-sdk@0
   ```

   The `@0` selects the final major version released before API version `2026-10-21`.
6. **Pin.** If the project calls Claude models numbered 4.6 or lower, leave the SDK at the version the project already runs, and fix that version wherever the package is installed. Those models lack support for `2026-10-21` on Bedrock, the latest SDK sends it by default, and an unpinned later install could upgrade the package and lead to 400 errors.
7. **Model listing.** Anthropic's example for listing available models depends on AWS's own Bedrock client, which is a separate package:

   ```bash
   npm install @aws-sdk/client-bedrock
   ```

Anthropic's client SDKs aren't the only option. An AWS SDK can call Bedrock directly; in Python that is `boto3`, installed with `pip install "boto3>=1.28.59"`.